Claude Code is the tool that Anthropic's article "How to integrate APIs seamlessly" (October 27, 2025) points to when integrations span multiple services or require comprehensive error handling across a codebase. The article says Claude Code analyzes API specifications, creates typed clients matching the project's patterns, and implements retry mechanisms with the project's existing utilities. Anthropic claims this reduces initial integration time by preventing common failure modes during implementation instead of discovering them in production.